**Is sending only the tool result enough?**

Sending the tool's output by itself does not satisfy the Claude API. The user's original message has to be there, followed by the assistant message in which Claude requested the tool (its tool use block), and then a user message carrying the output (the tool result block). Together these three make up the complete conversation history, which the follow-up request after a tool call is required to contain.